**If I disable my `--plugin-dir` copy of a plugin in settings, does it still block the version I installed from the marketplace? I'm worried I'll end up with neither.**

It doesn't block anything once disabled. In a Claude Code terminal session, an enabled session-only plugin, such as one loaded with `--plugin-dir`, replaces a same-named installed marketplace plugin or skills-directory plugin (one under `~/.claude/skills/` or `.claude/skills/`). A disabled one stops shadowing. For a manifest name of `hello-plugin`, add this to any settings file:

```json
"enabledPlugins": {"hello-plugin@inline": false}
```

With that entry in place, Claude Code loads the marketplace copy or the skills-directory copy of `hello-plugin` instead.